A login that works in `ant`, the Anthropic CLI, but is missing or stale in application code often means the two are reading separate folders. On Windows, this happens with PHP SDK releases earlier than 1.11.0. On Linux and macOS, it affects the Python, Java, Ruby and PHP SDKs, which stay with `~/.config/anthropic/` while `ant` moves to `$XDG_CONFIG_HOME/anthropic`. The symptom is a 401 or a credential error, and on those two systems the trigger is having `XDG_CONFIG_HOME` set. The remedy is `ANTHROPIC_CONFIG_DIR`, given the `Config dir` value that `ant auth status` prints.